**iManage and NetDocuments connectors in a Claude Cowork outside counsel review**

The iManage connector supplies Claude Cowork with matter files, budgets and invoice history. With that data, the variance check, which compares a matter's spend with its budget, runs against the system of record. The NetDocuments connector supplies matter workspaces and billing detail, so off-pattern billing entries are checked against the company's guidelines instead of a sample. Both serve the outside counsel review, the workflow that examines an external law firm's billing before a partner call.